Conversation scrolling in Claude Code's fullscreen rendering, which is a research preview, has two implementations: the earlier code and a rewritten version. On v2.1.341 or later, a user can pick between them with an environment variable. The rewritten scrolling code corresponds to `1` and the earlier one to `0`, and the variable's name is `CLAUDE_CODE_NEW_VIRTUAL_LIST`.

```json
{
  "env": {
    "CLAUDE_CODE_NEW_VIRTUAL_LIST": "1"
  }
}
```